**"Freeze Reference Layers": step 1 of scArches model surgery**

"Freeze Reference Layers" opens the model surgery workflow in the scArches (single-cell architecture surgery) guide of the scvi-tools skill in Anthropic's bio-research plugin. The step loads the saved scVI reference model, takes its AnnData object from `reference_model.adata`, and stores the latent representation of the reference cells under the key `X_scVI_before`, ahead of any extension with new data.

```python
import scvi

reference_model = scvi.model.SCVI.load("reference_model/")

adata_ref = reference_model.adata
adata_ref.obsm["X_scVI_before"] = reference_model.get_latent_representation()
```